When evaluation results remain too low even after raising effort on Claude Opus 5.6, the model to move to is Claude Fable 5.2. Tasks that involve demanding reasoning or long-horizon agentic work point to Claude Fable 5.2 as well. For most other workloads, and for anyone who hasn't settled on a model, the place to begin is the one designed for knowledge work and long-running agentic coding, which is Claude Opus 5.6.